During a repair, a few sandboxes for a brewery's batch-log agent were deleted, yet their disks are still there. The repair was a reinstall of the sandbox chart for self-hosted Claude Managed Agents on GKE, and the leftover disks are a known result: a sandbox deleted before the owner-reference update leaves its `workspace-<sandbox-name>` volume behind.

Removing them is the last step of the reinstall, and it can't be undone, because deleting a volume permanently deletes its files. The engineer compares two lists first:

```bash
kubectl -n cma get pvc
kubectl -n cma get sandboxes
```

A `workspace-<sandbox-name>` volume goes only if its sandbox is missing from the second list. Any volume whose sandbox still appears there stays, along with the batch logs stored on it.